**The Checks and Requests parts of the hosting report**

**Checks** and **Requests** organize the **Server Card Hosting Checks** report in the MCP Inspector web client (since 2.21.0), which examines how a Server Card, a remote MCP server's static JSON description, is served. The **Checks** section holds the individual checks, and its header totals them. **Requests** lists every request that the run made. The Inspector CLI offers the same checks through `server-card/check`, with one omission: the browser group, **CORS (this browser)**, does not run there.